**Rejecting forged, expired or reused grants**

A JWT with a previously seen `jti`, a passed `exp`, or an `aud` that lacks the authorization server's own issuer URL must not earn an access token. The same holds if its `typ` header differs from `oauth-wag+jwt`, or if its signature doesn't verify under the key set that the server trusts for `iss`. Four algorithms are acceptable: `ES256`, `ES384`, `ES512` and `RS256`. These rules apply to workload authorization grants signed by a self-hosted Claude Managed Agents deployment.